Tomás, a student building his first app for Zoom on a Node.js backend, knows he needs a secret value and a hashed version of it before he can start sign-in. He is unsure how long the secret should be and how to encode the hash.

These two values are the PKCE (Proof Key for Code Exchange) pair, which all Zoom Apps OAuth must use. The Zoom Apps SDK OAuth reference in the Zoom plugin, found in Anthropic's knowledge-work-plugins repository, generates them with the `crypto` module:

```javascript
const crypto = require('crypto');

const verifier = crypto.randomBytes(32).toString('hex');
const challenge = crypto.createHash('sha256')
  .update(verifier)
  .digest('base64url');
```

The verifier is 32 random bytes written as hex. The challenge is the SHA-256 hash of that verifier, encoded as `base64url`. Tomás keeps the verifier on his server, never exposing it to the client, and sends the challenge with the authorization request.